Once a month, the learning coordinator at an architecture firm emails the whole staff to ask who has signed up for training, then pastes the replies into a spreadsheet. Ben, the firm's developer, already has a small Rust reporting job and wants it to fetch the sign-ups from the firm's Anthropic organization.

The Anthropic Rust SDK exposes academy enrollments at `client.organization().academy().enrollments()`. The resource has a single method, `list(EnrollmentListParams)`, which calls `GET /v1/organizations/academy/enrollments`. Awaiting it returns `Page<AcademyEnrollment>`.

```rust
// params: EnrollmentListParams; awaiting yields Page<AcademyEnrollment>
client.organization().academy().enrollments().list(params).await
```

Reading is all that this resource offers. Ben's job can put the organization's enrollments into the coordinator's monthly report, but it cannot enroll a colleague or cancel an enrollment through `enrollments()`.